**Q: On a Claude Tag connector's page, the Access dropdown for a channel shows my credentials and then some bundle names. If I choose a bundle, does the channel get only this connector's key?**

No, it gets the whole bundle. Each row's **Access** picker under **Assign access** lists the connector's own credentials first. After them comes every bundle on the **Bundles** tab that holds one of the connector's credentials.

Selecting a bundle there attaches that bundle at the place, along with everything else the bundle holds. Suppose you're on the Datadog connector's page and pick a bundle that holds Datadog and PagerDuty credentials. The channel receives both. Look over the bundle's contents before selecting it, and if the channel should have only this service, choose one of the connector's own credentials from the top of the list.